**Restarting Claude Code without sandbox keys in `--settings`**

Taking three keys out of the `--settings` flag and then restarting Claude Code resolves one case of the `/sandbox` error `Sandbox settings can't be changed here`. The keys to drop are `sandbox.allowUnsandboxedCommands`, `sandbox.autoAllowBashIfSandboxed`, and `sandbox.enabled`, all of them Bash sandboxing settings. To confirm that this case applies, run `/status` and check the **Setting sources** line. This fix is the right one when the line lists `Command line arguments`; a listing of `Enterprise managed settings` calls for an admin instead.